**Q: All the filings are already saved on my laptop. Must I upload each PDF to Claude one by one?**

No. When the filings are already on your computer, the Claude Desktop app can read them directly from a folder, which saves uploading each file individually. Reading from a folder is optional, and attaching the PDFs also works. Whichever route you take, check that the set is complete before you ask for the analysis. For biotech due diligence that means the 10-K, 10-Q, proxy, clinical trial protocol and patent filings, since Claude's cross-document findings surface only when the documents are in context at the same time.